`effort` is the one field treated differently when an agent update in Claude Managed Agents (beta) supplies a `model` object. Normally that object replaces the stored one entirely and omitted fields are lost. If the model `id` is unchanged, however, omitting `effort` leaves the stored effort level in place. If the `id` changes, an omitted `effort` resets to the default of the new model.